Several invitations to a nonprofit's Claude organization never turned into members, and the volunteer who manages accounts cannot tell whether people turned them down or the invitations were removed. The Claude Compliance API separates the two cases. In the activity feed, `org_user_invite_rejected` records that an organization user invite was rejected, while `org_user_invite_deleted` records that one was deleted. He can fetch both types in one request:

```
GET /v1/compliance/activities?activity_types[]=org_user_invite_rejected&activity_types[]=org_user_invite_deleted
```

Both activities point to the invite through `invite_id`, which holds its tagged ID. That field is optional and may be null, so his script needs to handle entries without it.